**Different rules for built-in tools and MCP tools on one agent**

*Hey, do I need two separate agents if I want the server to vet built-in tool calls but want to approve MCP calls by hand?*

One agent is enough. In Claude Managed Agents (beta), the `tools` array can hold both an `agent_toolset_20260401` entry and an `mcp_toolset` entry, and each entry can have its own `default_config.permission_policy`. In Python:

```python
tools = [
    {
        "type": "agent_toolset_20260401",
        "default_config": {"permission_policy": {"type": "auto"}},
    },
    {
        "type": "mcp_toolset",
        "mcp_server_name": "github",
        "default_config": {"permission_policy": {"type": "always_ask"}},
    },
]
```

With `auto`, the server allows, denies or asks about each agent toolset call, while `always_ask` holds every MCP call for your approval. The name `github` must match the `name` of a server in the agent's `mcp_servers` array.